**Q: My understanding is that `/plan-payroll` in Claude for Small Business gets payroll ready but leaves the submitting to me. Correct?**

That's right. `/plan-payroll` checks that the business will have the cash, chases overdue invoices, and gets the payroll run ready for you to submit. The Claude for Small Business plugin has three related commands for other recurring money and stock chores: `/pay-the-bills` handles bills, `/restock` handles reorders, and `/tax-prep` handles quarterly taxes or 1099s. All of these start in approval mode, so Claude stages the work and nothing pays until you approve it.